**Q: If I connect my laptop to a Claude Code cloud session, that moves the session onto my laptop, right? I want it running locally and just want to check in from my phone.**

Connecting doesn't move anything. The session keeps running in the cloud and uses a folder on your laptop through Claude Desktop, which has to stay open for that access to work.

What you describe is Remote Control, the Claude Code feature for running the session itself on your computer and reaching it from other devices such as your phone or a browser. Choose by where the session should execute: connect your computer when a cloud session needs local tools or files, and use Remote Control when the session belongs on your own machine.